# Decision guide: what to do when `Space` doesn't start dictation in Claude Code

In the Claude Code CLI, voice dictation is triggered by the `voice:pushToTalk` action in the `Chat` context. Its default key is `Space`, the one binding serves hold mode (record while the key is down) and tap mode (tap to start, tap again to send), and it can be reassigned in `~/.claude/keybindings.json`. The guide below assumes the default key. Watch the prompt input while you press it and choose the matching branch.

**You hold `Space` and spaces keep piling up.** Voice dictation is likely turned off. Run `/voice hold` to enable it in hold mode.

**You hold `Space`, one or two spaces appear, and then nothing happens.** Dictation is on, but hold detection isn't triggering. Claude Code recognizes a held key only when the terminal sends key-repeat events, so it can't see the hold if key-repeat is disabled at the operating system level. Run `/voice tap`, since tap mode has no key-repeat requirement.

**You tap `Space` in tap mode, the prompt contains text, and a space is typed.** When the prompt has text and you are not resuming a recording that stopped by itself, `Space` keeps its ordinary job. Send the prompt or clear it, then tap again to record.

**You tap `Space` on an empty prompt and still get a space.** Turn tap mode on with `/voice tap`.

| What you see | Command or action |
| :- | :- |
| Holding produces a stream of spaces | `/voice hold` |
| Holding produces one or two spaces | `/voice tap` |
| Tapping types a space, prompt has text | Send or clear the prompt |
| Tapping types a space, prompt is empty | `/voice tap` |